`message = stream.accumulated_message` returns only once a Claude API stream has ended. In the Anthropic Ruby SDK, the returned message exposes `usage`, holding the final usage figures, and `content`, holding the content blocks of the response. The `stream` object comes from `client.messages.stream`.

```ruby
message = stream.accumulated_message
puts message.usage.output_tokens
message.content.each { |block| puts block.type }
```

Any `stream.text` loop should come before this call, as `stream.text` yields nothing after the stream is consumed.